A keyless Console sign-in in Claude Code (v2.1.242 or later) signs you in to the Claude Console and leaves you with an Anthropic profile instead of a stored API key. The general rules for Anthropic profiles apply to it. That includes where it ranks against your other credentials, the `Profile` row that appears in `/status`, and the features that need a claude.ai login.